**Q: I'm new to this. When the ap-processor skill in Anthropic's small-business plugin has to pick an account and job for a bill, what does it look at first?**

The skill's coding rules rank the evidence in five steps. First comes the vendor's history in this ledger. Second is the purchase order (PO), since a PO written against a job carries the job code. Third is the line detail on the bill, and fourth is the owner's stated rule, which holds until the owner changes it. The fifth step applies when none of those does: ask. Claude is told to use the strongest available signal and stop there, because, in the words of the rules, "Stacking weak signals produces confident nonsense."